Buried in the shared utilities of a real-estate listing site is a small helper that prepends `anthropic.` to every Claude model name whenever a request is headed for AWS. A developer wiring up a new listing summarizer wonders whether to call it.

If the summarizer runs on Claude Platform on AWS, the Anthropic-operated service reached through AWS infrastructure, the helper should be skipped. Model IDs there are the bare first-party strings, for example `claude-opus-5-6` and `claude-sonnet-5-6`, with no provider prefix. The `anthropic.` prefix belongs to Amazon Bedrock, the separate partner-operated service. In Python, the call looks like this:

```python
from anthropic import AnthropicAWS

client = AnthropicAWS()
client.messages.create(
    model="claude-sonnet-5-6",
    max_tokens=1024,
    messages=[{"role": "user", "content": "Summarize this listing: two-bedroom flat near the river."}],
)
```

The client needs `AWS_REGION` and `ANTHROPIC_AWS_WORKSPACE_ID` in the environment or passed as constructor arguments.